# How to stop the Claude pane from opening with one document

Claude for M365 can ask Office to open its task pane whenever an Excel, PowerPoint, or Word file opens. The request is an add-in setting stored in the file itself, named `Office.AutoShowTaskpaneWithDocument`. To turn it off for a single file:

1. Open the file with write access. In a read-only file the add-in hides the switch you need and leaves the stored value alone.
2. Sign in or connect, and wait for the chat to open.
3. In the add-in's settings, find **Auto-open Claude**. The **In this file** switch shows the value that the open file currently holds.
4. Turn the switch off. The add-in stores `false`, which is the method Microsoft documents for disabling automatic opening.
5. Save the file. Nothing takes effect until you do.

The value remains `false` until someone turns the switch back on, which writes `true`.

Your change reaches other people. Anyone who opens the file with an add-in that has the same add-in ID gets the same value. An add-in with a different ID keeps a separate value of its own, which your change does not touch.

The neighboring switch, **In files where you've opened Claude**, cannot undo this step. It matters only for files that hold no value yet, at the moment the chat first opens there: on means the add-in stores `true` and **In this file** starts on, and off means the value stays unset and **In this file** starts off. A file that already holds a value keeps it.

Seeing the switch does not prove that automatic opening works for you. The add-in shows it and writes the value in every install, while Microsoft supports automatic opening only for centrally deployed or sideloaded add-ins, and only for people who already have that add-in.